Readers of a true-crime newsletter submit questions about old cases, and the editor's drafting tool sometimes gets a refusal from Claude. The developer wants one call that tries another model when that happens and returns a single answer.

Server-side fallback on Claude Platform does this: the API retries a refused request on another model and returns one response. It is a beta feature, turned on with the beta header `server-side-fallback-2026-07-01`. It is available in beta on the Claude API and on Claude Models on Google Cloud (Anthropic managed).

Before wiring it in, the developer checks that the tool's model is supported. The supported models are:

- `claude-fable-5-2`, `claude-fable-5-1`, `claude-fable-5`
- `claude-mythos-5-2`, `claude-mythos-5-1`
- `claude-opus-5-6`, `claude-opus-5-5`, `claude-opus-5`
- `claude-sonnet-5-6`, `claude-sonnet-5-5`

Only a refusal from a safety classifier triggers the retry.